Bus depots use a maintenance-scheduling agent that hands vehicles to helper agents. Its developer wrote a guard that counts every child thread and warns near 25, and the warning fires whenever the agent asks its stronger consulting model several questions.

The guard is overcounting. In Claude Managed Agents (beta), each consultation with the advisor (the model the primary thread asks for guidance) runs as its own thread, and these advisor threads are exempt from the 25-child-thread limit. They do appear in the session's thread list, so the guard should filter them out by the `agent` field, which takes the advisor form with the configured model:

```json
{"type": "advisor", "model": "claude-opus-5-6"}
```

An advisor thread's `parent_thread_id` points to the primary thread. The guard can skip any thread whose `agent` has type `advisor` and count the rest.